**Q: Streaming is off on our self-hosted Claude Managed Agents server, yet lengthy replies still fail while brief ones succeed. A colleague told me to disable buffering in the model gateway. Is that right?**

That advice fits replies that stream. Yours don't, so the fix is in the read timeouts. Raise them on your model gateway, which carries the server's model calls, and on its proxies, so that they match `limits.model_call_timeout`. That limit defaults to 20 minutes.

It helps to confirm which mode you're in before changing anything. Replies in self-hosted Claude Managed Agents go unstreamed only when the server uses the `gateway` provider with `inference.gateway.streaming` off. That setting is off by default for the `bedrock-invoke` and `vertex-raw-predict` formats.